A batch script that calls Claude many times needs to recognize requests that could not be processed. The Messages API marks them with an HTTP status in the 4xx or 5xx range, and the response carries error details rather than a message. Exceeding the rate limit produces 429, while a server error produces 500. Python SDK users reach that number by catching `anthropic.APIStatusError` and reading its `status_code`.

```python
try:
    response = client.messages.create(
        model="claude-opus-5-6",
        max_tokens=1024,
        messages=[{"role": "user", "content": "Summarize this ticket."}],
    )
except anthropic.APIStatusError as e:
    if e.status_code == 429:
        print("Rate limit exceeded")
    elif e.status_code == 500:
        print("Server error")
```